**`runsc` handler and sandbox nodes on Amazon EKS**

`runsc` is the gVisor runtime that isolates sandbox pods for self-hosted Claude Managed Agents on Amazon EKS. The cluster needs a node group in which it is registered as a containerd handler with the name `runsc`. Those nodes carry this label and taint:

```text
label: cma.anthropic.com/sandbox-node=true
taint: cma.anthropic.com/sandbox-node=true:NoSchedule
```

The Helm chart then registers a RuntimeClass called `gvisor` against that handler.